The LinkedIn Ads Optimizer – Automations.app plugin, available in the Claude marketplace for auditing LinkedIn Ads in Campaign Manager, comes with 12 skills. Its listing describes these skills as "evidence-first" and "read-only." The listing also sets a limit on what the plugin does: it performs no account writes, makes no uploads and incurs no spend.